When a translation comes back odd, the team behind an async subtitle tool wants three things from a single Claude call: an identifier for the request, the body exactly as received, and the normal message object to keep working with.

The `anthropic` Python SDK provides these through `.with_raw_response`, which returns the HTTP response instead of only the parsed message. On an async client in 1.x, the pattern is:

```python
raw = await client.messages.with_raw_response.create(...)
print(raw.headers["request-id"], await raw.text())
message = await raw.parse()
```

There are three awaits: the request, the body as text, and the parsed message. The header lookup has none, since `.headers` is a plain attribute on `AsyncAPIResponse`. Code written for 0.x looked different on two of these lines: it used `raw.text` as a property and called `raw.parse()` without `await`.